**A second model call just to say "working on it"**

A garden-design app asks Claude to plan planting beds, and users wait while the model reasons. To fill the wait, the developer feeds the thinking summary to a second model call that condenses it into a short caption.

Thinking titles cover this need in the original request. They are short status lines that show users what Claude is working on while it thinks, and they arrive in place of the thinking summary. Anthropic launched them in beta on December 21, 2026 for Claude 4 and later models.

Three things are needed: a streaming request, the `thinking-display-titles-2026-12-01` beta header, and `thinking.display` set to `"titles"`:

```json
"thinking": { "display": "titles" }
```

Because the titles replace the summary on that request, the app displays them directly and drops the captioning call.